**Q: What does `anthropic_beta_plugin_marketplace` return if a marketplace holds a status or setting outside the documented lists?**

It returns the value as stored. In the Anthropic Terraform provider, this rule for values that the API does not yet name covers three read-only string attributes of the `anthropic_beta_plugin_marketplace` data source:

- `default_installation_preference`, whose named values are `required`, `auto_install`, `available` and `not_available`
- `source`, whose named values are `manual`, `github`, `gitlab`, `public_git` and `directory`
- `sync_status`, whose named values are `success`, `in_progress`, `failed_content`, `failed_transient`, `failed_auth` and `failed_limits`

A configuration that branches on any of these attributes can therefore meet a string outside the lists.